**Four vault tasks and the Ruby method for each (Managed Agents)**

Managing MCP credentials for Claude Managed Agents involves making a vault to hold them, adding a credential, rotating it later and archiving the vault. The Ruby SDK has one method per task:

- Making a vault calls `client.beta.vaults.create`.
- Adding a credential calls `client.beta.vaults.credentials.create`.
- Rotating a credential calls `client.beta.vaults.credentials.update`.
- Archiving a vault calls `client.beta.vaults.archive(vault.id)`.

All four hang off one root in the SDK's `beta` namespace, `client.beta.vaults`.

```ruby
client.beta.vaults.credentials.update(
  credential.id,
  vault_id: vault.id,
  auth: {
    type: "mcp_oauth",
    access_token: "xoxp-new-...",
    expires_at: "2026-05-15T00:00:00Z",
    refresh: {refresh_token: "xoxe-1-new-..."}
  }
)
```